**Worked example: two rows that could not be measured**

The variant manifest contract of the claude-for-manufacturing plugin (GitHub repository anthropics/claude-plugins-official) includes a sample study, `TS-2026-014`, that varies a bracket's wall thickness and rib count. The `design-space-explore` skill writes such manifests and `trade-study-report` reads them. Two sample rows follow.

```yaml
  - variant_id: V-005
    parameter_values: { wall_thickness: 5.0, rib_count: 4 }
    status: regeneration_failed
    status_detail: "Rib fillets self-intersect at 5.0 mm wall with 4 ribs; feature Fillet3 failed to rebuild."
    document_ref: null
    properties: {}
    analysis_results: null
    source_ref: "design-space-explore/2026-09-08/TS-2026-014"

  - variant_id: V-006
    parameter_values: { wall_thickness: 4.0, rib_count: 3 }
    status: skipped
    status_detail: "Requested hole_pattern variation is not a driving parameter in the base model; see parametric_check.requested_not_driving."
    document_ref: null
    properties: {}
    analysis_results: null
    source_ref: "design-space-explore/2026-09-08/TS-2026-014"
```

V-005 sits at the top of both parameter ranges. Self-intersecting geometry and features that will not rebuild at range extremes are expected under the contract, so the batch carries on and the failure is recorded as a row with its `status_detail`.

V-006 was skipped because of `hole_pattern`, which the sample header lists as `requested_not_driving: ["hole_pattern"]` under `parametric_check`. Whenever that list has entries, `trade-study-report` states that part of the requested design space went unexplored. The header also sets `variant_count_confirmed: true`. Had it been false, the report would note that the variant set was not confirmed with the engineer.

Both rows have a null document reference and empty properties. `trade-study-report` must present them as unevaluated options, since a zero would rank them best on a lower-is-better mass criterion. A related rule covers a single absent `properties` value: the option is reported as unscored on that criterion, and zero is never substituted.